To show how Claude can be integrated at every stage of the software development lifecycle (SDLC), so that development accelerates and processes run faster, Anthropic collected practices from its Applied AI team, inspired by that team's work with customers. The result covers three products: Claude Enterprise, Claude Code and Claude Tag. Louis Claxton is its author, its date is August 21, 2026, and its title is "The AI-native SDLC playbook".